**`previous_otlp_protocol` in the Claude Compliance API**

`previous_otlp_protocol` is an optional string field, which can also be null, on the activity type `org_office_agents_otlp_settings_updated`. The Claude Compliance API returns that activity from `GET /v1/compliance/activities` when the organization's Office agents OpenTelemetry monitoring export settings are updated. The field is paired with `new_otlp_protocol`, which is likewise an optional, nullable string. Code that reads either one should allow for the field being absent or null.